Audio setup for a Linux Zoom Meeting SDK app includes the setting `system.audio.type=default`, placed under `[General]`. The Zoom plugin, a partner-built plugin in anthropics/knowledge-work-plugins, writes it from its Dockerfile and again from `setup-pulseaudio.sh`, its script for headless PulseAudio, where a heredoc produces the content:

```bash
mkdir -p ~/.config
cat > ~/.config/zoomus.conf << EOF
[General]
system.audio.type=default
EOF
```

In both cases the destination named in the Meeting SDK Linux reference is `~/.config/zoomus.conf`.